**`read_page` in the Claude Messages API browser toolset**

`read_page` is a browser toolset tool in the Claude Messages API, with the input type `BrowserReadPageInput`. It returns a structured accessibility tree of the page. If the `ref` input is given, the tree is limited to the subtree rooted at that element reference. The output carries element references written like [ref_7], and later actions can use those references as their targets. This input reads the subtree under one such element:

```json
{
  "ref": "ref_7"
}
```